**Auto-memory and `/memory` in Claude Code**

Auto-memory is part of Claude Code's built-in memory system. It saves three kinds of information between sessions, and does so automatically: preferences, corrections and patterns. This saved material is separate from the `CLAUDE.md` files that you maintain by hand. To configure the memory system, run this command in Claude Code:

```
/memory
```